# Worked Example: A Single Research Agent in Eight Steps

To show what one agent can handle, Anthropic's guide "Building Effective AI Agents" walks through a hypothetical research agent built on Claude, with no particular model version named. The agent is configured with the Model Context Protocol (MCP), which connects it to systems such as content repositories, business tools and development environments.

1. **User query.** An employee asks: "Research remote work productivity tools that engineering teams are adopting and see if any correlate with our internal productivity metrics"
2. **Initial analysis.** Claude notes that two data sources are needed and that the external research does not initially depend on internal data, so the searches can run in parallel.
3. **Skills in action.** The agent draws on specialized skills, which are modular packages of knowledge and workflows.
4. **Task decomposition and planning.** The plan covers a web search, internal database queries, parallel execution and a correlation methodology.
5. **Parallel tool execution.** Native parallel tool calling lets Claude run a web search tool and a SQL database tool, both via MCP, at the same time. The guide says this significantly reduces total response time.
6. **Iterative analysis and refinement.** Claude turns to the think tool, which it uses for deeper analysis between actions, and finds that it lacks specific data on engineering team preferences. Refined web and SQL queries follow.
7. **Data synthesis and correlation.** A further pass with the think tool cross-references tool implementation timelines with performance data while accounting for external factors.
8. **Result generation.** Extended context capabilities keep the full conversation context available as Claude writes consolidated results.

The example illustrates the guide's point that a single agent with multiple tools can carry a relatively complex task.